A graduate student keeps dozens of tabs open for her thesis, along with years of bookmarks. Before asking Claude to collect census figures from a public site, she is curious whether it will be working among all those tabs.

With Claude Cowork's built-in browser, it won't be. This browser, part of the Claude desktop app, is separate from the user's own. Anthropic puts it as "It's Claude's browser, not yours," and says that Claude never sees the user's tabs, bookmarks, or passwords.

When she gives Claude the census task, a different browser opens in Cowork's side panel, and the navigation, clicking, and typing happen there. Nothing from her own browser is shared unless she chooses to share it, for instance by bringing a login over for a particular site.